Freelance web developer Amara keeps one Claude Code conversation open all day. She debugs a client's checkout page in the morning and then starts an unrelated blog theme in the same window, because she is afraid of losing the checkout discussion.

That habit is expensive, since stale context wastes tokens on every subsequent message. The `/clear` command starts fresh and is meant for switching to unrelated work. She does not have to give up the earlier conversation either. In the terminal, adding a name to the command labels the session she is leaving:

```text
/clear checkout-bug
```

The general form is `/clear <name>`. When the client writes back about the checkout page, Amara runs `/resume` to return to that session. In the meantime, her blog theme messages no longer carry the morning's debugging history.